Windsurf, the AI coding platform that runs its IDE and its Cascade coding agent on Claude, had 800,000+ active users and 1,000+ enterprise customers at the time of Anthropic's customer case study about the company. The same study puts its throughput with Claude at over 100M tokens processed per minute. All three figures describe Windsurf as it stood when that case study was written.